Gareth, an IT administrator at a Microsoft-based insurer, wrote a Claude Code policy for a team by typing the team's display name. His developers sign in, but the token shows long identifiers where he expected names.

Claude apps gateway signs developers in with Microsoft Entra ID when `oidc.issuer` is `https://login.microsoftonline.com/<tenant-id>/v2.0`. To match developers by group, Entra has to send either groups or App Roles.

With groups, Gareth adds a groups claim to the app registration. Entra emits group Object IDs by default, and if it does, those IDs are what he puts in `managed.policies.match.groups`.

For human-readable names, he defines and assigns App Roles in Entra, then sets `oidc.groups_claim: roles`. Both gateway options belong in `gateway.yaml`, which the gateway reads at boot.